`client.organization.workspaces.archive(workspace_id)` archives a workspace in the Anthropic Python SDK. It sends POST /v1/organizations/workspaces/{workspace_id}/archive, and its return value is the `Workspace`. The `client.organization.workspaces` resource lists no `delete` method; its methods are `create`, `retrieve`, `update`, `list` and `archive`. In the example, `client` is the SDK client.

```python
workspace = client.organization.workspaces.archive(workspace_id)
```